**Q: I'm building an admin screen that shows what each user has connected, and I'd like to display their saved keys. Which API call returns them?**

None does. In Claude Managed Agents (beta, header `managed-agents-2026-04-01`), the secret values you supply to a vault credential are treated as sensitive, write-only fields. You can send them in, but API responses never include them. A vault here is the collection of third-party credentials for one end user.

The write-only fields are:

- `token`
- `access_token`
- `refresh_token`
- `client_secret`
- `secret_value`

These are the names used in Python; some SDKs spell them differently, such as `accessToken` in Java and PHP or `AccessToken` in C# and Go. Design the screen so that it doesn't depend on reading any of them back.